A sports analytics company has postponed replacing its early link between Claude and a statistics server until the season ends, several months away. The engineer figures the old setup can run untouched, and she considers pruning its scheduled jobs.

One job has to survive. In Claude Enterprise, an MCP tunnel whose page shows "This is a beta tunnel" has a server certificate that expires after 90 days. Until the tunnel is replaced, she needs to check that certificate renewal runs, whether the install uses Helm or Docker Compose.

On Docker Compose, the renewal job is in the host's schedule. It gets removed only when the old install is stopped with `docker compose down`, after members have moved to the new tunnel's connectors and the old connectors are removed.